Reviewing a pull request for a furniture-assembly helper, an engineer wants a short list of lines to watch for: which ones make the SDK stop recording the conversation on its own?

The Claude SDK tool runner (beta) normally appends each tool-call turn to its history. Certain calls inside the loop tell it that you are managing history yourself, and it skips the append for that iteration:

- **Python SDK:** `append_messages()`. Include the assistant message and tool result in what you append.
- **TypeScript SDK:** `pushMessages()` or `setMessagesParams()`. The iteration's assistant message and tool result are dropped.

To read the current request parameters in TypeScript, use `runner.params`, for example `runner.params.max_tokens`. Python's similarly named `set_messages_params()` does not belong on the list, because the Python runner still appends automatically after it.